Hannah, a product manager preparing board materials, has read rival write-ups that list features for pages and never say what to do about them. She wants hers to be easy to scan and to lead to a decision.

Anthropic's product-management plugin (repository anthropics/knowledge-work-plugins) has a competitive-brief skill that takes a competitor or feature area as its argument:

```
/competitive-brief $ARGUMENTS
```

The skill tells Claude to use tables for feature comparisons and clear headers for each section of the brief. It also tells Claude to keep the strategic implications section concise and actionable, because "this is where the value is for the reader." The skill calls those strategic implications the "so what" and describes them as the most valuable part of competitive analysis. Its instruction about them is direct: "Do not skip this."